Claude Opus 5 sits in the middle of the fast mode price range at $10 USD input and $50 USD output per million tokens (MTok). Below it, Claude Opus 5.6 and Claude Opus 5.5 cost $8 input and $40 output. Above it, Claude Fable 5.2 and Claude Mythos 5.2 cost $16 input and $80 output. Prompt caching multipliers and the data residency multiplier apply on top of these rates. On Claude Models on Google Cloud (Google managed), Google Cloud sets the fast mode prices.